A penetration tester knows that a web page contains parts no visitor ever sees. She asks whether an AI browsing agent has been tested against traps placed there.

Anthropic reported on August 25, 2025 that it had run special red-teaming, meaning simulated attacks, and built mitigations for browser-specific attacks on the pilot version of Claude in Chrome. One example was hidden malicious form fields in a webpage's Document Object Model (DOM), invisible to humans. Others were hard-to-catch injections through the URL text and the tab title, which only an agent might see. On a "challenge" set of four browser-specific attack types, Anthropic's new mitigations reduced the attack success rate from 35.7% to 0%. The zero applies to that challenge set. In the broader testing in autonomous mode, Anthropic reported a rate of 11.2% with mitigations.